**Q: I've read the big numbers from Anthropic's Claude Cowork usage post. Are there any categories that line up with actual business functions, and how large were they?**

Anthropic names several that map cleanly onto recognizable knowledge-work functions in its May 2026 sample of Claude Cowork sessions. Research and intelligence work came to 6.4% of sampled sessions, and data analysis and business intelligence followed at 5.8%. Sales and revenue operations made up 4%, while legal and compliance work was smaller at 1.3%. These percentages are shares of the 1.2 million sessions sampled between May 11 and 31, 2026, and each one labels the work performed in a session, whatever the user's job title happened to be.